# Design note: a role access viewer

**Goal.** An internal page shows what each RBAC Role in our Claude Enterprise organization allows. It reads from List RBAC Role Permissions in the Claude API's beta reference, and it works for Enterprise organizations only, as the RBAC Roles API does.

**Blanket rows are expanded.** Two actions, `capability_access_all` and `capability_access_all_ga`, are blanket capability-access modes, meaning one row covers many product-feature entitlements. The feature grid marks every entitlement that such a row covers. A grid built only from individually named grants would show less access than the role effectively has.

**The stable-features mode is labeled as variable.** `capability_access_all_ga` grants the portion of the `capability_access_all` entitlements that belong to stable features, and that portion is whatever it is at permission-check time. The viewer therefore keeps the mode name beside the expanded list and does not store the list as fixed. It never derives model access from either mode, because neither one grants model-access entitlements.

**Broad connector grants get three columns.** Rows whose resource is `connector` or `all_connectors` can carry three kinds of action, and each kind has a column: tool access (`use` or `always_allow`), scope (`grant`), and authentication method (`interactive` or `managed`).

**Failures are keyed on the error code.** The viewer reads `error.details.error_code` from the response body and shows a separate message for each endpoint-specific value.

| `error.details.error_code` | HTTP status |
|---|---|
| `organization_type_not_supported` | 400 |
| `parent_organization_required` | 400 |
| `rbac_role_not_found` | 404 |

A fallback message covers the general HTTP errors, which this endpoint can return as well.